Claude Platform on AWS is operated by Anthropic and billed through AWS Marketplace. It serves as an alternative to running Claude on Amazon Bedrock, and it typically gives same-day access to features. "Typically" is the operative word, since same-day access describes the usual case. Customers who already call Claude through Bedrock have a migration guide to follow when they move over.